"Add context to improve performance" is a Claude prompting principle: say why an instruction matters. The motivation gives current Claude models, including Claude 4.6 and later models and Claude Haiku 4.5, more information about the developer's goals, and they can generalize from it to deliver more targeted responses. "NEVER use ellipses" is the less effective form of a rule. The more effective form reads: "Your response will be read aloud by a text-to-speech engine, so never use ellipses since the text-to-speech engine will not know how to pronounce them."